Stored Agent Skill versions that look like `"1759178010641129"` date from the Claude API's `skills-2025-10-02` beta, which identified versions by epoch microseconds. Once an integration leaves that beta, each such value should be swapped for the version's `id`, or for `latest`. When a Messages request names a Skill in `container`, its `version` field can hold one of those two values, and Anthropic Skills also allow the catalog version. A Python reference using `latest`:

```python
{"type": "anthropic", "skill_id": "xlsx", "version": "latest"}
```